**Overpayments, credit notes, and tiny invoices on the Claude API**

Suppose an organization overpaid a Claude API invoice or received a credit note. The credit on its account is then applied to an invoice automatically. A different case arises when an earlier invoice came to under $0.50: the billing system can't charge so small an amount, so it rolls into the following invoice. Either situation shows up on the invoice under the same label, "Applied balance."